The Schwab read rules in Anthropic's Claude for Financial Advisors plugin list identifiers that Claude must leave out of what it returns. Claude never returns a position, lot, transaction, alert or feed ID. A taxpayer ID is also never returned, even in masked form. The counterparty on a money movement can include a bank account number, so the rules have Claude return the counterparty's name and mask any account number in it.